**What a zero in the wrong column usually means**

Some columns in a Claude app's eval output, such as `cost_usd` or `latency_s`, should never read zero. If one does, the likely explanations lie in the eval's own code: it read a field under the wrong name, a lookup failed without complaint, or an exception was hidden behind a default value. The correct classification for that zero is a runner bug. Accepting it as a finding is the mistake called trusting a zero.